**Why marketplace plugins stop arriving on their own**

An administrator who expects Claude Desktop on 3P to install and update plugins automatically, and sees neither happen, may have a marketplace entry that is behaving as `"available"`. That can result from a commit SHA written in shortened form. It can also come from a field placed on the wrong kind of source: `ref` on a `url` source, or `manifestSha256` on a git source. The check is to open the entry for that marketplace (the `marketplace.json` plugin catalog) and confirm that it carries a valid pin if it needs one.